**Stopping the add-in, feedback, or attachments in Claude for M365**

To make Claude's Office add-in refuse to run at all, an admin adds the kill-switch slug `addin.access` to the `disabled_features` configuration key. Narrower goals have their own slugs in that key. Preventing users from rating responses with thumbs up or down, and from seeing the follow-up prompt, takes `thumbs`. Preventing users from attaching files to a conversation in Claude for Excel, PowerPoint, Word, or Outlook takes `file.upload`.